**A Microsoft 365 tool answers with a permission error**

A member works with Claude in Claude Desktop, and one of the Microsoft 365 connector's tools comes back with a permission error. The cause is an unapproved Microsoft Graph permission on the agency's Entra app registration. In Claude for Government, an administrator starts in Microsoft Entra by adding the needed permission to the registration's **API permissions** and repeating **Grant admin consent**. The last step happens on the Config page, where the same permission is chosen under **Access** on the **Microsoft 365** card.